A base container image inherited by a bakery's order-summary job sets `ANTHROPIC_ORGANIZATION_ID` for some earlier project. The job configures its Google project and workspace, runs the `ant` CLI against Claude Models on Google Cloud (Anthropic managed), and stops with an error.

That variable is one of Anthropic's five federation variables, and the CLI stops when only some of them are set. Filling in the rest is the wrong repair, because the CLI can then use them instead of the Google Cloud settings. All five should be unset before the CLI calls this offering, which is the Claude API reached through a Google Cloud project:

```bash
unset ANTHROPIC_FEDERATION_RULE_ID ANTHROPIC_ORGANIZATION_ID \
  ANTHROPIC_SERVICE_ACCOUNT_ID ANTHROPIC_IDENTITY_TOKEN \
  ANTHROPIC_IDENTITY_TOKEN_FILE
```

For this offering, the CLI's token comes from Application Default Credentials.